**Nondeterministic serialization and related invalidators**

Nondeterministic serialization produces different bytes for the same data on different requests, which breaks Claude API prompt caching because the cache matches on the exact bytes of the prefix. Two relatives behave similarly: a library that reorders keys or fields, and a value that holds steady within one request but changes between requests. Code review tends to miss all three. Comparing consecutive request payloads brings them to light.